Deadlines can turn up while a clinic student is running `/client-intake`, `/draft` or `/status` in the legal-clinic plugin from Anthropic's claude-for-legal repository. Those skills are meant to pass such a deadline along with its fields already filled in, leaving the student to confirm and add it. To keep the same date from being entered twice, a match on case_id + type + due_date is flagged as a likely duplicate and prompts a question first. Both behaviors belong to `/deadlines`.